An engineer at a podcast production company wants his Windows tool to update an on-screen indicator whenever a guest's audio status changes in a Zoom meeting. He needs the meeting to tell his code when that happens.

Step 2 of the Zoom Windows Meeting SDK pattern, as set out in the Zoom plugin's architecture guide in Anthropic's knowledge-work-plugins repository, handles this with the observer pattern. The developer writes a C++ class that derives from the feature's event interface, which is named `I[Feature]Event` or `I[Feature]CtrlEvent`. For audio, that interface is `IMeetingAudioCtrlEvent`.

```cpp
class MyAudioListener : public IMeetingAudioCtrlEvent {
    void onUserAudioStatusChange(IList<IUserAudioStatus*>* lstAudioStatusChange) override {
        // React to audio events
    }
    // ... implement all pure virtual methods
};
```

His indicator logic goes inside `onUserAudioStatusChange`. The class must implement all of the interface's pure virtual methods, including the callbacks that he has no use for.